Fed up with approving steps during a long database migration rewrite, a backend developer starts Claude Code on his bare laptop with `--dangerously-skip-permissions`. He has shell command sandboxing enabled and figures that covers him.

It does not. With this flag Claude acts without asking first, apart from the actions that no permission mode auto-approves. No prompts remain to catch a mistake, so the isolation boundary is what protects his system. The built-in sandboxed Bash tool constrains only shell commands; file tools, MCP servers, and hooks would still run directly on the laptop.

Sessions using `--dangerously-skip-permissions` should always run inside a container, a virtual machine, or the sandbox runtime (a beta research preview), which bring those parts inside the boundary too. On Linux and macOS he must run that environment as a non-root user.